**Page2AI: Web Pages as Markdown for a Language Model**

Page2AI is a plugin listed in the Claude marketplace. According to its listing, it takes the URL of a public web page and converts that page into clean Markdown for use as LLM context. Markdown is a plain-text format that marks document structure with simple symbols. LLM context is the material handed to a large language model to read while it works on a request.

The conversion is selective. Four kinds of content are carried over from the original page:

- headings
- code blocks, together with their language hints, which are the labels that identify a block's programming language
- tables
- tab panels

Navigation is dropped, so it does not appear in the Markdown.

A second kind of selection is left to the user. Page2AI accepts a query along with the URL, and when a query is passed, the plugin returns only the sections of the page that match it. The two kinds of trimming differ in what drives them: navigation is dropped as part of the conversion, while narrowing the result to matching sections depends on the user supplying a query.

Fetching takes place remotely. The hosted Page2AI server at page2ai.igorsaevets.com retrieves the pages, and for that reason, the listing says, nothing is installed on the user's computer.